**Trial requests can't map HIPAA coverage**

Sending test calls and noting which ones go through is not a valid way to learn what is covered in a HIPAA-enabled Claude API organization. Success is no proof of coverage under the Business Associate Agreement (BAA). Coverage is determined by reading the signed BAA, together with the HIPAA Implementation Guide and the feature eligibility table, and that check comes before any protected health information is sent. The signal that such testing would depend on, the `400` `invalid_request_error` saying features are "not available for HIPAA-configured organizations", can't be trusted to flag every uncovered feature.